When a browser sign-in page tells a Claude Code developer that the redirect address isn't registered, the fix belongs to the administrator of the Enterprise Admin Console organization. For a `broker` sign-in flow that means adding the redirect URI for browser sign-in, and otherwise it means registering the redirect URI for the terminal. During browser sign-in with a gateway, an Amazon Bedrock proxy, in-app Workforce Identity sign-in, or the browser replacing `broker`, Claude Code points to this with the hint `ask your administrator to add the address ending in /gateway-sign-in/callback`.